Tomás is building an internal dashboard for a logistics firm. His spreadsheet lists the team's AI agents by friendly labels such as "My First Agent", and he plans to drop those labels into a URL to look each one up.

The lookup he needs is Get Agent, a beta Managed Agents endpoint of the Claude API at `GET /v1/agents/{agent_id}`. It takes one path parameter, `agent_id`, a string that is the unique identifier of the agent to retrieve. An identifier looks like `agent_011CZkYpogX7uDKUyvBTophP`. The friendly label is a separate field, `name`, in the returned object, so Tomás adds an ID column to his spreadsheet and builds the URLs from it:

```bash
curl https://api.anthropic.com/v1/agents/agent_011CZkYpogX7uDKUyvBTophP \
    -H 'anthropic-version: 2026-10-21' \
    -H 'anthropic-beta: managed-agents-2026-04-01' \
    -H "Authorization: Bearer $ANTHROPIC_API_KEY"
```